**Can we make Claude API requests valid only from our office and data center addresses?**

An organization IP allowlist does this: it limits the IP addresses your requests can come from. An organization admin sets it up. Among the security measures for a Claude Managed Agents (beta) deployment, it is an optional one.

Consider the allowlist when two conditions hold. First, you use the first-party Claude API. Second, your organization's requests come from fixed public IP addresses that you control. The risk is an incomplete list, because addresses you miss can be locked out. Before the admin turns it on, collect every public address from which your organization sends requests.